**Comparison: two single-company prompts for Claude's Equity Research plugin**

The Claude marketplace listing for the Equity Research plugin says the plugin is used to analyze earnings, generate investment ideas, and draft initiating coverage reports with structured equity research workflows. Two of its example prompts focus on one named company, and they ask for different kinds of work.

| | Earnings Analysis | Initiating Coverage |
|---|---|---|
| Company in the example | AAPL | Shopify |
| Action requested | Analyze | Draft |
| Frame of reference | Consensus estimates | A bull/bear framework |
| Output requested | An analysis with key takeaways highlighted | An initiating coverage report |

The Earnings Analysis prompt reads:

"Analyze AAPL earnings results vs consensus estimates and highlight key takeaways"

This request sets a company's earnings results against consensus estimates, meaning the combined forecasts of analysts, and then asks for the main points to be drawn out.

The Initiating Coverage prompt reads:

"Draft an initiating coverage report for Shopify with a bull/bear framework"

Here the request is for a document. An initiating coverage report is an analyst's first report on a company, and a bull/bear framework sets the optimistic case beside the pessimistic case.

One prompt identifies its company by the ticker AAPL, while the other uses the company name Shopify.